CRFs (case report forms), clinic notes, product accountability records, specimen tracking logs, questionnaires, and audio or video recordings are examples of documents a trial site reviews for quality. Which ones are reviewed, by whom and how frequently should be written in the site's quality management SOPs (standard operating procedures). Those SOPs should also explain how data, and biological specimens when applicable, are evaluated for protocol compliance, ethical standards, regulatory compliance and accuracy against source documents. This expectation applies to clinical and laboratory sites alike under Section 10.1.8 of the NIH/FDA protocol template in the clinical-trial-protocol skill in anthropics/healthcare.